**Q: Some of our engineers load unpacked extensions into Claude Desktop. Can IT turn that off, and does it disable the ones they've already loaded?**

IT can remove the option, but existing installs stay active. Setting the device key `developerModeEnabled` to `false` makes two things unavailable on that computer: the app's developer tools and the option to install an unpacked extension. Unpacked extensions that are already installed keep working. Your device management tool delivers the key through a configuration profile on macOS or under `HKEY_LOCAL_MACHINE` in the Windows registry, and it applies to every account that signs in. To stop installed extensions from loading, set a different key, `isDesktopExtensionEnabled`, to `false`.